As an open-source Agent Skill, the Claude API skill gives Claude up-to-date reference material for building on the Messages API and on Claude Managed Agents, across eight languages. Anthropic released it on April 29, 2026, through two channels. It came bundled with Claude Code, and it was published in the `anthropics/skills` repository on GitHub:

```
https://github.com/anthropics/skills/tree/main/skills/claude-api
```